**We bill internal teams per agent session. For ones that get cut off by the spend cap, how do I capture the final cost while streaming?**

Remember the most recent `session.usage` event. When a Claude Managed Agents session pauses at its cap, a `session.usage` event with the final cost arrives immediately before the `session.status_idle` event whose `stop_reason.type` is `budget_reached`. By the time you see the idle, the figure has already gone past, so store it on the way. In TypeScript:

```ts
let lastUsage
for await (const event of stream) {
  if (event.type === 'session.usage') lastUsage = event
  if (event.type === 'session.status_terminated') break
  if (event.type === 'session.status_idle') {
    if (event.stop_reason.type === 'requires_action') continue
    break
  }
}
```

If the loop exited on `budget_reached`, `lastUsage` holds the event with that final cost.